`cache_control` placement in Claude API requests should follow a deliberate prompt caching design and never be improvised. The design has four parts: respecting the prefix-match invariant, under which cache hits depend on a matching prefix; classifying inputs by how stable they are; following established breakpoint patterns; and avoiding known anti-patterns. Dynamic content above a breakpoint, for example, breaks the cache, and unique per-request payload can never be cached.